**I assumed a Claude Code session could only be named when I launch it. I forgot, so am I stuck with an unnamed one?**

You aren't stuck, since the Claude Code CLI lets you set a name at several points. At startup, pass it with the `-n` flag:

```bash
claude -n auth-refactor
```

Partway through a session, use the slash command below. The name then shows on the prompt bar too.

```text
/rename auth-refactor
```

The third route is the session picker, the interactive list of saved conversations that opens with `/resume` inside a session or `claude --resume` with no arguments. Highlight the session there and press `Ctrl+R` to rename it. A name set in any of these ways works with `claude --resume <name>` and `/resume <name>`.